**Q:** I use git worktrees a lot. After `claude purge`, Claude Code printed `Transcripts may stay for any git worktrees`. I assumed that purging the main checkout would cover them all. What's left to do?

**A:** Don't count on the first purge having covered them. That message, and the related `Transcripts stay for sessions in <path>`, tell you that transcripts remain or may remain for worktree sessions. Handle it in two steps. First, check that each worktree belongs to this project. Then run the command on each worktree that passes the check, giving its path:

```
claude purge <path>
```

The order matters: the ownership check comes before the purge, and a worktree that doesn't belong to this project shouldn't be purged as part of this cleanup.